**Checking which workspace rate limits were removed**

When a rate limit is deleted from a workspace, the Claude Compliance API activity feed keeps a record of the workspace (`workspace_id`), the model group the limit had covered (`model_group`) and the kind of rate limiter involved (`limiter_type`). Deletions have an activity type separate from creations and updates, named `platform_workspace_rate_limit_deleted`, and this request returns only those entries:

```
GET /v1/compliance/activities?activity_types[]=platform_workspace_rate_limit_deleted
```